**Glossary: Enterprise Frontier Safeguards storage terms**

Enterprise Frontier Safeguards (EFS) is in beta. These terms describe what EFS can place in a bucket in your own cloud account.

**Data category.** One of three kinds of content that EFS can write to a customer-owned bucket: Sealed Safety Data, Transcripts, and Safety Correspondence. Two things separate the categories from each other: who is able to read them, and what follows when Anthropic can't write to the bucket.

**Sealed Safety Data.** Prompts, responses, and model reasoning, encrypted in Anthropic's format. Its purpose is automated safety monitoring. Owning the bucket doesn't make it readable: your team can't read Sealed Safety Data.

**Transcript.** A copy of a prompt and its response that Anthropic writes in a form your team can read. Transcripts might cover requests that never lead to a Safety Case, so plan who can read the bucket.

**Safety Correspondence.** The collective name for Safety Cases, Safety Notices, and the Safety Case Responses that your team writes. Your team can read it, and so can Anthropic. None of these items ever contains your prompts or responses.

**Safety Case.** One part of Safety Correspondence. It holds identifiers and details, such as status, timestamps, policy categories, any enforcement action taken, and references to the related Transcripts. The prompt and response text isn't in the case; the case refers to the Transcripts that hold it.

A useful way to keep the terms apart is to ask where prompt text appears. It's present in Sealed Safety Data, which your team can't open, and in Transcripts, which your team can. It's absent from all Safety Correspondence.